Fatima changed the model that reviews Claude's actions at her logistics company and wants proof on one laptop before the rollout.

To confirm `autoModeClassifierModel`, the model for Auto mode's built-in safety check in Claude Desktop on 3P, she follows four steps:

1. Quit and reopen Claude Desktop.
2. Start a session in Auto mode on a model other than the one she set.
3. Have Claude call a connector tool, and select **Continue** if Code shows a card with **Stop** and **Continue**.
4. Check the provider's or gateway's logs for requests to the model she set.

If those requests don't appear, she opens `cli-diagnostics-log.txt` in the diagnostic report. A `verdict` line from her test means that the provider reviewed the action, which is expected.